An IT administrator at a logistics firm has configured Claude Desktop on 3P for the dispatch software team. Before the developers start using Code sessions, the sessions in the app that run Claude Code, she wants to know how her settings reach them. She assumes that every key travels the same way.

They do not. Claude Desktop on 3P hands each configuration key to every Code session by one of two routes. Some keys are passed directly, and these are called always-applied keys; `inferenceModels` and `organizationInstructions` are examples. The others are delivered as managed policy. A single key can use both routes: tools set to `"ask"` in `builtinToolPolicy` are always applied, while argument-scoped rules in that key, such as `Bash(curl *)`, arrive as managed policy. For each setting she relies on, she should first establish which route carries it.